**Baseline comparison for Claude Code skills**

A baseline comparison is the way to evaluate a Claude Code skill, covering both whether Claude invokes it and whether its output is right. Collect a few realistic prompts. Run each prompt in a fresh session with the skill available, run it again with the skill turned off, and compare the results. The fresh session is important: context left over from authoring the skill will mask gaps in the skill's written instructions.